**Starting browser and desktop calls before the response finishes (Python)**

A Python agent that uses both the beta browser and computer toolsets of the Claude SDK can begin a tool call while the response is still arriving. Open your two driver classes (`MyBrowser` and `MyDesktop`, which you write along with their arguments) in one `with` statement, stream the run, and print each stream's final message. The early start comes from `run_tools_eagerly=True`, passed here beside `stream=True`.

```python
task = "Copy the heading on example.com into the open text editor."
with (
    MyBrowser(backend, url_policy=url_policy) as browser,
    MyDesktop(display, confirm=confirm) as desktop,
):
    runner = client.beta.messages.tool_runner(
        model="claude-opus-5-6",
        max_tokens=1024,
        tools=[browser, desktop],
        messages=[{"role": "user", "content": task}],
        stream=True,
        run_tools_eagerly=True,
    )
    for stream in runner:
        print(stream.get_final_message())
```